**`/api/prometheus/grafana/api/v1/rules` and `/alerts`**

These read-only, Prometheus-compatible Grafana endpoints report alert rule state. The `rules` route returns all groups and their rules, each with `state` (`firing`, `pending` or `inactive`), `health`, `lastEvaluation` and per-instance `alerts[]`. It accepts `dashboard_uid`, `panel_id`, `rule_name` and a repeatable `state`. The `alerts` route returns a flat list of active alert instances. Per the grafana-api skill in `anthropics/claude-tag-plugins`, replacing `grafana` in the path with a datasource UID reads an external Alertmanager or Prometheus.

```
GET /api/prometheus/grafana/api/v1/rules?state=firing
GET /api/prometheus/grafana/api/v1/alerts
```